A developer running a customer-support bot for a bike-sharing service has linked an AWS KMS key to the bot's Claude Platform workspace. The Claude Console said **Workspace settings updated.**, but she'd like evidence from her own side that the key is in use.

With a customer-managed encryption key (CMEK), the key lives in your cloud account and Anthropic calls it there. Once the attached key takes effect, your cloud provider's audit log shows Anthropic's calls to the key, so that log is where to look. The AWS KMS key policy grants access to this IAM role:

```text
arn:aws:iam::915198916910:role/anthropic-cmek-client-us
```

The policy allows it `kms:Encrypt`, `kms:Decrypt` and `kms:DescribeKey`. While reading CloudTrail, she should remember that each check of the key in Claude adds four expected access-denied errors.